# Timeline of a BigQuery query job that overwrites a table

This sequence traces one asynchronous job and the cautions that Anthropic's bigquery-api skill (in the bigquery plugin, repository `anthropics/claude-tag-plugins`) attaches to each stage.

**Before submission.** The job will use `WRITE_TRUNCATE` as its `writeDisposition`. The skill's reference classes this setting as irreversible, together with `DELETE` on datasets, tables, routines and models. It directs Claude to confirm the fully-qualified target and, preferably, to run a `dryRun` or a `SELECT` first.

**Submission.** The job goes to `jobs.insert`, which is `POST /projects/{p}/jobs`. The project `{p}` in this URL is the billing project.

```json
{
  "configuration": {
    "query": {
      "query": "SELECT ...",
      "useLegacySql": false,
      "destinationTable": {"projectId": "p", "datasetId": "d", "tableId": "t"},
      "writeDisposition": "WRITE_TRUNCATE"
    }
  },
  "jobReference": {"projectId": "...", "jobId": "...", "location": "..."}
}
```

**A retry.** If the request has to be sent again, the `jobReference.jobId` matters. Repeating `jobs.insert` with the same ID returns the job that already exists and creates no duplicate. This idempotency holds only when the ID is supplied. The synchronous `jobs.query` call is not idempotent, and neither is the streaming `insertAll`, although `insertAll` accepts a per-row `insertId` for best-effort deduplication.

**Execution.** BigQuery runs the job in the location of the data that it touches.

**Polling, fetching or cancelling.** From the moment the job exists, `jobs.get`, `getQueryResults` and `jobs.cancel` must each pass the same `?location=`:

```
GET /projects/{p}/jobs/{jobId}?location=...
```

A call with the location missing or wrong returns `404 notFound`. The status is misleading, because the fault is in the location parameter.